**An API token that worked in the cloud sandbox is unavailable in yours**

Picture an agent that calls an internal service with a token kept in a vault. Under a `cloud` environment of Claude Managed Agents (beta), the real value is swapped in as traffic passes Anthropic-managed egress. After a move to `self_hosted`, traffic exits through the developer's network, and that swap has nowhere to happen. Rework the integration around a host-side custom tool or MCP credentials. The credential type that is not yet supported for self-hosted sandboxes is the vault `environment_variable`.